**Highly sensitive information in Claude chats**

Anthropic's guidance on sensitive information recommends that users of Claude Free, Pro and Max, and of Claude Code with those accounts, be thoughtful about sharing highly sensitive details, even though privacy protections are in place. Its examples are financial information (SSN, credit card numbers, bank account details), health records or medical information, passwords or private login credentials, and confidential business or personal documents.